# Choosing a next step after brand discovery in the Brand Voice plugin

Brand Voice is a Tribe AI plugin for Claude Cowork. Its discover-brand skill has an agent search a company's connected platforms for brand materials and produce a discovery report, which lists what was found, any conflicts between sources, and open questions. After presenting that report, the skill tells Claude to offer four next steps. This guide matches each one to a situation.

**The report looks complete and guidelines are the goal.** Choose "Generate guidelines now". This option chains to the following command and uses the discovery report as its input:

```
/brand-voice:generate-guidelines
```

**The report raises questions that matter.** Choose "Resolve open questions first". The user and Claude work through the high-priority questions before any guidelines are generated.

**The findings should be kept.** Choose "Save report". The discovery report is stored either in Notion or as a local file.

**Coverage is low.** Choose "Expand search". Discovery then searches additional platforms, or searches deeper.

One outcome has its own error-handling rule. If all searches return empty results, the skill instructs Claude to flag the discovery as "low coverage" and to suggest two remedies: the user can provide documents manually, or check the platform connections.

The skill lists the four offers in this order: generate guidelines now, resolve open questions first, save the report, expand the search.